Once a generated token for Claude Platform on AWS has expired, Python code must replace both the token and the client, because the SDK performs no automatic refresh of these short-term API keys. A helper can repeat the two steps on demand:

```python
from token_generator_for_aws_external_anthropic import TokenGenerator
from anthropic import AnthropicAWS

def new_client():
    token = TokenGenerator(region="us-west-2").get_token()
    return AnthropicAWS(api_key=token, aws_region="us-west-2")
```

The beta `AnthropicAWS` client accepts the token through `api_key`, just as it would a key from the AWS Console. The token itself comes from `TokenGenerator.get_token()`.